An ed-tech company building an essay-feedback tool wants a small experimental area on Claude Platform open only to its four researchers. The cleanup stalls when the lead tries to remove an organization admin and a billing member from it.

The area is a workspace, a division of the organization's API usage with its own roles. Organization admins and billing members get workspace roles automatically, and while they hold those organization roles they cannot be removed from workspaces. Their workspace roles are fixed as well, with a single exception: a billing member can be upgraded to Workspace Admin.

The lead could therefore raise the billing member to Workspace Admin but cannot reduce or remove either person's access directly. Any other change starts at the organization level. The lead must first change that person's organization role, and then their workspace access can be altered.